**In the Claude Agent SDK workshop's customer-support breakout, the customer in T-1050 was charged twice. Shouldn't the agent just refund them?**

It shouldn't, and that's the trap. In case T-1050 of anthropics/agent-sdk-workshop, the customer reports a duplicate charge and demands a refund. The account is past-due, though, so the two charges are a catch-up payment and the current payment. Both are legitimate.

Which result you get depends on the prompt. A lazy prompt leads the agent to issue a bad refund. A prompt that tells it to verify before acting leads it to the correct explanation of the two charges. The case is one of several deliberate edge cases in this Python Claude Agent SDK workshop where the obvious move is wrong.